Cowork can end up switched off for a Claude Enterprise organization as a result of a change to its HIPAA settings. For that reason, the administrator who manages members' macOS and Windows computers verifies afterward, with help from an organization Owner, that Cowork is on, and confirms in Claude Desktop that the setting is in effect. The change that can cause this is the Primary Owner applying the HIPAA configuration.